# Worked example: a Claude Code mod that reports on the prompt cache

A team runs `claude -p` from scripts and wants a record of prompt cache behavior. They write a mod, a plugin extension that calls Claude Code through `$`, using four features added in Claude Code 2.1.333 (November 30, 2026).

**Step 1: get the data.** The release added `promptCache` to `$.session.usage()` and to `session.measure`. It tells the mod whether the prompt cache is warm, when it expires and why it last missed.

**Step 2: send it to the collector.** The team already has an OpenTelemetry collector. From this version any mod can send its own records there, and they arrive as `claude_code.plugin_event`.

**Step 3: post a summary to an internal service.** The mod uses `$.http.fetch`, which gained three things: `timeoutMs` (up to ten minutes), `redirect: "manual"`, and `{ base64 }` request bodies. If the service returned a long response, `$.http.stream` would read the body as it arrives.

**Step 4: finish before exit.** The mod registers the post with `$.session.waitUntil`. For `claude -p` and SDK runs, Claude Code then waits up to 30 seconds at exit for that work.

The two limits are different sizes. A fetch may be given a timeout of ten minutes, but the wait at exit is at most 30 seconds, so the team picks a `timeoutMs` below 30 seconds for this last request.